**The one condition for detouring through an older model**

Leave the history exactly as it accumulated, and a detour from Claude Fable 5.1 through Claude Fable 5 or Claude Opus 5 loses nothing on return. Claude Fable 5.1 picks up the `thinking` blocks it wrote earlier, the block the older model contributed, and those it writes afterward; this was observed on the Claude API through four turns. If the same history goes to the older model again, exactly the Claude Fable 5.1 blocks are dropped and its own survives. The pattern is called a round trip.